**Q: Private ranges like 10.x aren't blocked by default when an allowed name resolves there in srt, right? How do I block them?**

Right. Anthropic Sandbox Runtime (srt) does not deny private-use space by default, because allow-listing an intranet hostname is legitimate. When allow-listed names must stay out of it, use `network.deniedResolvedAddresses`, which lists extra IP addresses or CIDR ranges that allowed hostnames must not resolve to. Entries can be IPv4 or IPv6, are written unbracketed, and apply to any port:

```json
{
  "network": {
    "deniedResolvedAddresses": ["10.0.0.0/8", "172.16.0.0/12", "192.168.0.0/16", "100.64.0.0/10", "fc00::/7"]
  }
}
```

Before dialing an allowed hostname directly, srt's proxy drops any resolved address in these ranges.